**A hundred presses, three hundred seconds**

One call can press a key at most 100 times, and it presses once if no count is given. One call can hold a key, or pause, for at most 300 seconds. These ceilings apply to the Claude API computer use toolset, `computer_toolset_20260801`. The count is `repeat` on the `key` member, shown here at its maximum:

```json
{ "text": "Tab", "repeat": 100 }
```

The time is `duration`, shared by `hold_key` and `wait`. Of those two, `wait` is the member that simply holds off the next action, which helps when a program is still loading.